**Q: I sponsored an MCP SEP a while back, and all I tracked before `Final` was the reference implementation. Has that changed?**

Yes, for some SEPs. SEP-1850 makes the sponsor responsible for tracking reference implementation progress before marking a SEP `Final`, and SEP-2484 (created 2026-03-27) extends that duty. For in-scope Standards Track SEPs, those that introduce or modify observable protocol behavior, you also confirm one of two things. Either a conformance scenario tagged with the SEP number has been merged along with a complete traceability file (the `sep-NNNN.yaml` file mapping requirements to checks or exclusions), or an exemption is documented in the SEP. Process and Informational SEPs are exempt from the conformance test requirement.